Admins and Owners of a Claude Enterprise organization don't need to configure anything to keep their access to Anthropic's human support team, and other users get AI support until someone adds them to a designated group. This continuity comes from the launch defaults of the Support contacts setting, which arrives switched on and with the Always include Admins and Owners box already checked.